Same-day arrival is the release timing Anthropic promises to customers who use the Claude Platform through AWS. In Anthropic's words, "New features and betas arrive the same day they reach the Claude API." The service covered by that statement is Claude Platform on AWS, which bills customers on a single AWS invoice.